A new engineer joins a team making a gardening almanac app and asks which call feeds which. The app has a connected Model Context Protocol (MCP) client, `mcpClient`, and an Anthropic TypeScript SDK client, `anthropic`. She can fetch prompts, tools and resources but doesn't know where each result belongs.

The SDK's MCP helpers, from the beta module `@anthropic-ai/sdk/helpers/beta/mcp`, sit between the MCP call and the Claude API method:

- A prompt is fetched with `getPrompt()`, converted by `mcpMessages()`, and passed as `messages` to `anthropic.beta.messages.create()`.
- Tools are fetched with `listTools()`, wrapped by `mcpTools(tools, mcpClient)`, and passed as `tools` to `anthropic.beta.messages.toolRunner()`.
- A resource fetched with `readResource()` becomes message content through `mcpResourceToContent()`.
- A resource can instead go through `mcpResourceToFile()` into `anthropic.files.upload()`.

`mcpMessages()` and `mcpResourceToContent()` throw `UnsupportedMCPValueError` on values that the Claude API doesn't support, while `mcpResourceToFile()` takes any MIME type.